**Q: How does `/pdf-viewer:sign` open the file, and how does it spot signature boxes?**

It calls the `display_pdf` tool to open the PDF in the interactive viewer, or it reuses an existing `viewUUID`. The command then has Claude check the returned `formFields` for fields of the signature type. Those entries include the page and the bounding-box coordinates of each signature field, which gives Claude a location to work with. This is the second step of the `/pdf-viewer:sign` workflow in the PDF Viewer plugin, which Anthropic publishes in the anthropics/knowledge-work-plugins repository on GitHub; the first step is obtaining the user's signature image.